PulseAudio is "the #1 issue for raw audio in Docker", in the words of the `meeting-sdk/linux` skill from the partner-built Zoom plugin (anthropics/knowledge-work-plugins). The Zoom Meeting SDK for Linux needs PulseAudio and a config file to deliver raw audio, and this holds even in headless environments. The skill's fix installs `pulseaudio` and `pulseaudio-utils`, then creates `~/.config/zoomus.conf` with a `[General]` section.

```bash
apt-get install -y pulseaudio pulseaudio-utils

mkdir -p ~/.config
cat > ~/.config/zoomus.conf << EOF
[General]
system.audio.type=default
EOF
```